# Decision record: which Claude API backs the live activity feed

**Context.** The product shows a feed while an agent reconciles inventory through dozens of tool calls. The team wants each entry to come from Claude's progress updates: brief notes for the person watching, written between tool calls, that say what Claude found and what it will do next. They are not reasoning, which suits a feed meant for warehouse staff.

**Option A: Claude Managed Agents.** The display setting for progress updates is not available here. A Managed Agents agent has no `thinking` field, and therefore no display value to set. A feed built on this product would follow the agent's progress through session events.

**Option B: the Messages API.** This is the only API with the setting. Each request sets `thinking.display` to `"updates"`, sends the `thinking-display-updates-2026-08-18` beta, and uses a supported model such as `claude-sonnet-5-5`.

**Decision.** Option B, because the feed is specified around the text of the updates.

**Consequences.**

- The product depends on a beta wherever it is hosted. Progress updates are in beta on Microsoft Foundry, Claude Platform on AWS, the Claude API, Amazon Bedrock (bedrock-runtime included), and Claude Models on Google Cloud in both the Google managed and Anthropic managed forms. Changing platforms doesn't change that status.
- The feature is eligible for zero data retention (ZDR), with restrictions that apply to Covered Models.
- Any workload that later moves to Managed Agents needs its feed rebuilt on session events.